**Four fates of a lever in a Claude API latency search**

Levers are the changes that might make a Claude API workload faster. In a measured latency search, which compares many of them on an eval, each one ends up in one of four places.

**Measured.** The search admits every lever that fits the shape of the workload, anything the user named, and anything newer than the list it started from.

**Excluded with a reason.** Each lever left out gets one line with the reason beside it. The reason "not available" needs particular care. It must be confirmed on the lever's fetched documentation page and never taken from a cached availability table alone, since the eval can expose a lever that fails but never gets to correct a skip.

**Priced only.** Paid levers are measured when the user has named a cost limit per task or has said speed at any price. Without either statement they receive a price, a description and the label "not tried: above your cost limit". Pairings that could stay within the limit are exempt from this rule and can be measured.

**Run first, judged afterwards.** A larger model and a higher effort level are paid levers too, with one difference: nobody knows their cost per task until they have run. The sweep that varies model, effort and thinking together therefore includes them in its quick first pass, a run over a subset of the tasks, and judges them on the cost measured there.

For a team that has named no limit, a paid lever whose price is known in advance usually stops at the third place, while a move to a higher effort level takes the fourth.